**`retry-after` and `anthropic-ratelimit-requests-*` in the Plugins API**

`retry-after` is the header that the Claude Enterprise Plugins API sends with `429 Too Many Requests` when a request goes over a rate limit. Its value is the number of seconds to wait. Responses also include `anthropic-ratelimit-requests-*` headers, which describe the limit that applies. On marketplace validation they report its 10-per-minute limit, and on a `429` they report whichever limit refused the request.